"It quits in under a second and never quotes anything." A developer at a moving company is describing a TypeScript worker for Claude Managed Agents. When a returning customer opens the chat, the worker launches its tool-handling loop, waits for the customer to type, and only then submits the text.

The worker is built on the reference custom tool loop, Anthropic's TypeScript pattern for answering calls to an app's own tools across reconnects and restarts. On starting, that loop reads the session's history. If the last turn recorded there is over, it ends at once. For a returning customer the previous conversation is finished, so the loop has nothing to wait for and exits.

Reverse the two steps. Send the `user.message` event with `client.beta.sessions.events.send(session.id, ...)` first, and start the loop afterward. The loop needs `@anthropic-ai/sdk` 1.19.0 or later.